A user who already knows the name of a Claude Code plugin (a packaged set of skills, subagents, hooks and MCP server configs) can add it without leaving the current session. The process has three steps: the plugin's details appear for review and for picking a scope, the installation runs, and a brief summary is printed. The slash command that starts this sequence is `/plugin install` followed by the plugin's name, as in `/plugin install github@claude-plugins-official`.